# `disableEssentialTelemetry`

`disableEssentialTelemetry` is a managed-configuration key for Claude Desktop on third-party (3P). Set to `true`, it stops both the app and Claude Code from sending crash or error reports to Anthropic. It also ends product analytics and Claude Code's usage telemetry.

Two exceptions apply. In versions before Claude Desktop 20.24353.0, product analytics and Claude Code's usage telemetry stop only when `disableNonessentialTelemetry` is `true` too. And when the Claude API is your provider, the usage metrics for your organization's own reports keep flowing unless `disableNonessentialTelemetry` is also set to `true`.